Price adjustment, indemnity, consent required, rep and warranty, or walk are the recommendations listed at the end of an example diligence finding. Above that line sit the issue number and title, the request list category, severity under the house scheme, the virtual data room path and document name, and the finding itself. Claude is told to match the finding template in the practice CLAUDE.md exactly, writing bullets instead if the seed memo was bullets. This formatting rule belongs to diligence-issue-extraction, from the corporate-legal plugin in Anthropic's claude-for-legal repository.